**Q: I keep seeing people ask how to "join a meeting via API" with Zoom. Does the Zoom plugin for Claude cover that kind of question anywhere?**

It does. The Zoom plugin, a partner-built plugin in Anthropic's knowledge-work-plugins GitHub repository, includes a use-case guide titled "Meeting Links vs Embedding (REST `join_url` vs Meeting SDK)". The guide calls the topic a high-frequency confusion cluster and gives three typical requests that come out of it:

- "Generate Zoom Meeting URLs server-side"
- "Join meeting via API"
- "Can I use the `join_url` inside Meeting SDK?"

The guide answers them with one decision between two options: the `join_url`, which is Zoom's meeting link, or the Zoom Meeting SDK, which embeds a meeting inside an application.